**Q: My understanding is that product managers at Canva build their own feature prototypes with Claude. Have I got that right?**

Yes. According to Anthropic's customer story, Canva's product managers use Claude to develop prototypes of new features and to explain concepts visually to engineers or designers, a use the story labels product visualization. Samantha Garrett, who heads Canva's internal AI Solutions team, passed along one product manager's comment: "Claude has allowed me to create prototypes I wouldn't have attempted otherwise, giving me a visual way to communicate my ideas to the team." That remark is a single employee's experience as relayed by Garrett.